At a ski resort, an agent tunes lift-ticket pricing rules in one long turn. Early on it launches a background command that re-runs a simulation whenever a rules file changes, and it records its findings in a memory store. Past the first hour, simulation results stop updating and some recent findings are missing.

Both symptoms come from the sandbox time limit in self-hosted Claude Managed Agents on Kubernetes and Docker Compose. After about 1 hour the sandbox stops, and the turn continues in a new one. Background commands are not restarted there, and changes to memory stores that had not been saved yet are lost.

The developer should instruct the agent to confirm that its background command is alive before relying on it, and to relaunch it if not. Files in `/workspace` do carry over, so a copy of the findings kept there survives.